The endpoint health panel on the Claude Enterprise Inference hooks settings page is best-effort. If Anthropic cannot read the counters, the panel displays zero failures and no errors, with no error of its own, so a clean panel alone doesn't prove that your AI security server is healthy. Its **Failures per minute** figure includes every failure, even the network and DNS errors that never trip the circuit breaker. The figure can therefore be high while **Circuit breaker tripped** remains empty.